Someone looking for a phone number or video call to resolve a Claude or Claude Console problem will not find one, because Anthropic provides neither, and its human specialists do not staff a live chat. Help arrives in writing instead, through email and the support messenger. An Enterprise customer that needs to work through an issue live has a separate route: asking its Anthropic account team to set up a live working session.